A robotics lab is moving its log-analysis agent onto its own GPU servers, where the simulation data already lives. Until now, the agent's shell scripts called a metrics service with a key that the platform swapped into outgoing requests.

That mechanism does not move with it. In Claude Managed Agents, an `environment_variable` vault credential gives the sandbox an opaque placeholder, and the real secret is substituted at egress, as the request leaves. This requires Anthropic-managed egress, so the credential type is not supported with self-hosted sandboxes, where your own worker supplies and runs the file and bash tools.

The lab has to choose. It can keep this workload in a `cloud` environment and retain the credential. Or it can go `self_hosted` and reach the metrics service another way, such as a custom tool: the agent emits `agent.custom_tool_use`, and the lab's application runs the allowed call and returns `user.custom_tool_result`.